**Confirming that Claude Code loads your shared instructions**

After connecting `AGENTS.md`, the instruction file shared across coding tools, to Claude Code, you should verify that the `CLAUDE.md` carrying it is loaded. It doesn't matter whether that `CLAUDE.md` contains an `@AGENTS.md` import or is a symlink made with `ln -s AGENTS.md CLAUDE.md`. Start your next session and look for `CLAUDE.md` in the **Memory files** list, which this command displays:

```text
/context all
```